`Bot::leaveMeeting()` is the graceful-disconnection routine in the meeting-bots guide of the partner-built Zoom plugin (anthropics/knowledge-work-plugins). It runs in a set order. The bot stops its raw data subscriptions, stops raw recording through the recording controller if recording is active, leaves the meeting, and then waits for `onMeetingStatusChanged(MEETING_STATUS_ENDED)` from the Zoom Meeting SDK.

```cpp
void Bot::leaveMeeting() {
    GetAudioRawdataHelper()->unSubscribe();

    auto recCtl = m_meetingService->GetMeetingRecordingController();
    recCtl->StopRawRecording();

    m_meetingService->Leave(LEAVE_MEETING);

    // Wait for onMeetingStatusChanged(MEETING_STATUS_ENDED)
}
```